**Q: I've debugged Workload Identity Federation before. Does any of that carry over when the `setup` service for my Claude Platform MCP tunnel can't authenticate?**

It carries over directly. The setup component of MCP tunnels on Claude Platform (research preview) runs as a Helm Job or as the Compose `setup` service. It authenticates to the Tunnels API by exchanging an OIDC JWT through your federation rule.

When that exchange fails, the failure modes are the same ones you know from Workload Identity Federation: subject, audience, issuer, JWKS and lifetime. Work through them as you would for any failed exchange. Tunnels add two causes of their own: an audience mismatch with the Helm chart's default of `api.anthropic.com`, and a `403` after a successful exchange, which points to scope or workspace membership.